**Which Python Agent SDK interface suits a chat app?**

*I'm putting together a little chat window for my team where people type, Claude answers, they follow up, and so on. I also have a script that decides its next step after reading what Claude said. I've only used `query()` so far. Should I stick with it?*

Move to `ClaudeSDKClient` for both projects. In the Python Agent SDK, that class is the one to choose for interactive applications such as chat interfaces, which covers your chat window. It is also the right pick whenever the next action depends on Claude's response, which describes your script. `ClaudeSDKClient` keeps multiple exchanges in the same context, while the `query()` function is built for one-off tasks with a single exchange.